Managed Agents offers Claude's web fetch tool, which reads webpages and PDFs from URLs, without three of its options: `citations`, `max_uses` and `cache_control` are not available there. The Messages API accepts two of these directly on the `web_fetch` tool definition, namely `max_uses`, which caps the number of fetches, and `citations`, which enables citations on fetched content. A Python tool definition for a Messages API request can set both:

```python
{
    "type": "web_fetch_20250910",
    "name": "web_fetch",
    "max_uses": 5,
    "citations": {"enabled": True},
}
```